The Research Desk workshop app requires Node.js 22+ and an Anthropic API key with Managed Agents access. It is started with three commands:

```bash
npm install
cp .env.example .env.local        # set ANTHROPIC_API_KEY and EDGAR_IDENTITY
npm run dev                       # http://localhost:3100
```

Once the app is open, the user performs **Setup → Provision the desk**, which is needed only one time. After that, **Scorecards → Analyze NVDA** shows a single analyst at work, and **Desk** opens the chat with the head of research agent.